Building a /manager-review skill in Claude Cowork does not depend on any plugin, so a user whose admin controls plugins and has not yet enabled the relevant one can go straight to the prompt. For users who do have access, a ready-made starting point exists: /performance-review and other people-ops skills. These come with the Human Resources plugin, whose scope covers recruiting, onboarding, performance reviews, compensation analysis and policy guidance.